**`claude remote-control` in an untrusted directory**

`claude remote-control`, also available as `claude rc`, starts Claude Code's Remote Control server mode. In a directory you haven't trusted, it exits with code 1 if it can't ask whether to trust the directory, for example when standard input or standard output is redirected or piped:

```text
Error: Workspace not trusted. Please run `claude` in /Users/you/project first to review and accept the workspace trust dialog.
```

Run `claude` there from a terminal, accept the workspace trust dialog, then rerun your original command. This fix doesn't work in the home directory, where trust is never saved.